`com.anthropic` is the group ID of both dependencies that a Java project declares to call Claude in Microsoft Foundry. One is the core SDK, `anthropic-java`, and the other is the Foundry artifact, `anthropic-java-foundry`. In Gradle the pair is written like this:

```kotlin
implementation("com.anthropic:anthropic-java:3.27.0")
implementation("com.anthropic:anthropic-java-foundry:3.27.0")
```

A Maven build lists the identical artifact IDs, each at version `3.27.0`.